`message.usage`, the input and output token counts of a Claude API call, is read before the refusal check in the Python ticket routing evaluation function. The function returns it even when Claude declines the request, because some refusals are billed. In this code, `message` is the response from `client.messages.create`.

```python
usage = message.usage
if message.stop_reason == "refusal":
    return "", "", False, usage
```